**Older or newer model, same label**

Choosing between `claude-opus-4-5-20251101` and `claude-mythos-5-2` changes nothing about the release status of sending only the latest turn to the Claude Messages API. Both models support that pattern, and for both it is a beta capability, just as it is for every other supported model. No model has it at a different stage. The pattern uses the `thread` request parameter and is known as message threads.